**Can Claude enter a vendor bill into QuickBooks for me through the Small Business plugin?**

No. According to the QuickBooks report traps file in Anthropic's Small Business plugin, the QuickBooks connector cannot write purchases. Its write surface, meaning what it is able to write, is sales-side only: invoices, estimates, customers, products, payment links, recurring invoices and payroll. The connector has no create-bill, create-vendor or create-expense tool. The plugin's skills must therefore never offer to enter a bill, create a vendor or record an expense in QuickBooks. They can only read those records and stage the work elsewhere.